Earnings Reviewer, a managed-agent template in Anthropic's `anthropics/financial-services` repository, treats earnings transcripts and press releases as untrusted input. Its security design is three-tier isolation. The tiers are `transcript-reader`, then `model-updater` together with the Orchestrator, and finally `note-writer`. Each tier has its own list of tools and connectors, and just one of the three, `transcript-reader`, touches the untrusted documents.